A veterinary clinic's scheduling app, built in C#, is getting a Claude assistant that runs the clinic's own functions. The developer pasted the body of an example into a new file without its top lines and now cannot tell where names like `MessageCreateParams` or `Model` should come from.

The feature in play is the tool runner in the Claude API's C# SDK, a beta helper that runs tools when Claude calls them. Anthropic's C# example opens with four imports and three aliases:

```csharp
using System.Text.Json;
using Anthropic;
using Anthropic.Helpers.Beta;
using Anthropic.Models.Beta.Messages;
using MessageCreateParams = Anthropic.Models.Beta.Messages.MessageCreateParams;
using InputSchema = Anthropic.Models.Beta.Messages.InputSchema;
using Model = Anthropic.Models.Messages.Model;
```

Two of the aliases, `MessageCreateParams` and `InputSchema`, point into `Anthropic.Models.Beta.Messages`. The third differs: `Model` resolves to `Anthropic.Models.Messages.Model`, with no `Beta` in its path, and supplies values such as `Model.ClaudeOpus5_6`.